**Why silencing the history-edit error shouldn't be permanent**

Discarding invalid thinking blocks keeps Claude Fable 5.2 requests succeeding, but the model loses that reasoning and output tokens can go up. That makes the `"drop_block"` option, which needs the `thinking-binding-controls-2026-08-01` beta header, a temporary measure while the code that edits `system`, `tools` or earlier messages gets repaired. When a mismatch could only come from a bug in your code, production is better served by the default, `"error"`. Both values belong to `thinking.block_binding.prefix_mismatch_behavior`.